The vendor spreadsheet at a wedding-planning software company has a column headed "terms that apply." An engineer who wants couples to log in with their Claude accounts has to fill in that cell before the feature goes on the roadmap.

The feature is Signing in with Claude, which runs on Claude Platform OAuth. Anthropic provides Claude Platform OAuth as a Beta Service, meaning prerelease software, under the developer's agreement with Anthropic and the Service Specific Terms. The Commercial Terms of Service are one example of such an agreement. The engineer therefore enters two items: the company's own agreement with Anthropic and the Service Specific Terms.

A note in the next column records the beta warnings. Endpoints, parameters, and behavior can change during the beta, and the service might not be suitable for production use.